Blocking `*.claudemcpcontent.com` has a limited effect on Claude Desktop and claude.ai. The interactive widgets that render some tool results in a conversation, including the MCP Apps that some connectors provide, will not load, because they come from generated subdomains of that domain. Everything else in the app continues to work while the block is in place.